**Q: Opus 5.6 vs. Sonnet 5.6: which one has fresher training data?**

Neither is ahead of the other. Claude Opus 5.6 and Claude Sonnet 5.6 were both trained on data up until October 2026. That date is their knowledge cutoff, meaning the point where the data they were trained on ends. If recency of knowledge is what you are comparing, these two are tied, and both run later than Claude Opus 5.5 and Claude Sonnet 5.5, whose training data goes up until June 2026. Keep in mind that Opus 5.6 and Sonnet 5.6 may not be aware of events or information from after October 2026, and their answers about such events may not be accurate.